**I'm an account exec with a few deals open right now. Is the Klue connector for Claude only good for general competitor background, or can it help with a particular deal?**

It is meant for particular deals. Klue's listing in the Claude marketplace says that with Klue's MCP, sellers get real-time, cited answers about their specific deals that are in flight. The listing names three subjects for those answers: positioning, objections, and what to do next. The connector's tool list also includes deal tools such as `deals_get-buyer-requirements` and `deals_get-recent-deal-tips`.